An agency administrator using Claude for Government turned traces off in the managed settings document for the Claude add-ins in Office. A week later she notices log entries at her collector that have no event name, and she wonders whether her setting was ignored.

The setting is working. Those entries are the diagnostic log records of the Claude for M365 add-in, which describe the add-in's own warnings and errors. Every custom OpenTelemetry collector receives them at `{your_url}/v1/logs`, no matter how it was configured, including one whose settings document has traces off. A record is sent whenever the add-in logs a warning or an error. She can tell the two kinds of log apart by one field: the records for prompts, model calls, and tool calls, such as `office_agent.user_prompt`, carry `event.name`, while diagnostic records have none.